The Regulatory Source Catalog, used by the reg-feed-watcher skill in Anthropic's regulatory-legal plugin, grades each feed by format. A JSON API is structured and rated best. RSS/Atom is semi-structured and rated good. An HTML page needs scraping or change detection, and an email-only feed requires a Gmail or Outlook MCP. Authentication has three labels: None means open, Key means a free but registered API key, and Paid means a subscription. A ⚠️ flag marks entries that users or regulators have reported as unreliable or discontinued; these should be verified before configuring.